**Q: After EFS setup finishes, does last month's Claude traffic get moved into our own storage?**

It doesn't. Enterprise Frontier Safeguards (EFS), Anthropic's beta Zero Data Retention offering with customer-owned storage, has no retroactive effect. Coverage begins at the moment your configuration takes effect, and traffic sent before that point isn't covered.

Anything written earlier stays in the place where it was originally written until it expires. So last month's data remains in its current location for the rest of its lifetime, while new Messages API requests in the configured workspace come under EFS. When you note the cutover, use the time the setup took effect as the dividing line.